# Worked Example: Planning an E-Filing Connector for Claude for Legal

Suppose the operator of a state court e-filing system wants to build an MCP (Model Context Protocol) connector, a server that offers tools to Claude, for Anthropic's Claude for Legal plugins. The CONNECTORS.md guide in anthropics/claude-for-legal settles several design choices.

**Step 1: Confirm the demand.** Court e-filing systems, meaning PACER write and state e-filing, are on the wanted list. The entry carries a condition: such a connector comes "with a hard irreversibility gate, obviously."

**Step 2: Sort the tools.** The guide prefers read-heavy tools, so the operator starts with those that search, fetch and list. A tool that files a document is a write tool, in the same class as tools that create or send. It needs an explicit confirmation prompt on the client side, and the operator states this requirement in the tool's description.

**Step 3: Plan for failure.** When the filing system is unavailable or a rate limit is reached, the connector should degrade gracefully. The operator has it return a clean error rather than let the call time out. Claude for Legal plugins have a fallback for a connector that is not responding, and the guide rates a clean error above a timeout.

**Step 4: Expect testing.** After the operator submits a pull request, the maintainers test the connector against the plugin workflows. Passing the retrieval-quality and injection-resistance checks earns a place in the default `.mcp.json`, the file that lists a plugin's shipped connectors. Otherwise the connector is documented in the plugin README, where users can find it and add it themselves.